**Q: Which defenses get flagged in an ip-legal infringement triage memo?**

The "Defenses and thresholds" part of the memo, as laid out by the infringement-triage skill in Anthropic's claude-for-legal repository, is mode-specific, so its contents depend on whether the matter is trademark, copyright, patent or trade secret. The template lists the dilution fame threshold, the registration prerequisite, the § 512 safe harbor, invalidity, inequitable conduct, preemption, reverse engineering, consent, license, laches and the statute of limitations. The instruction to Claude is to flag each one that applies to the mode. A trade secret triage, for instance, raises preemption and reverse engineering. The flags identify issues for an attorney and do not decide whether a defense succeeds.